**Producing an annotated PDF from cited passages**

A highlighted copy of a PDF lets users see the passages behind a cited answer at a glance. The Claude Cookbook citations notebook builds one by taking citations from a Claude API response, finding each cited passage on its page, and saving the result as a separate annotated file. The library doing the PDF work is PyMuPDF, which Python code loads with `import fitz`. In this condensed sketch, `page_num` is a zero-based page index and `text_to_find` is a citation's `cited_text`:

```python
import fitz  # PyMuPDF

doc = fitz.open(pdf_path)
page = doc[page_num]
for inst in page.search_for(text_to_find.strip()):
    highlight = page.add_highlight_annot(inst)
    highlight.update()
doc.save(output_pdf_path)
doc.close()
```